Going idle at `requires_action` divides a turn's trace into pieces. Picture an agent turn in a Claude Managed Agents session (beta, header `managed-agents-2026-04-01`) with async tools: it is `running`, goes idle at `requires_action`, and later returns to `running`. OpenTelemetry records the time before the idle point and the time after it separately, although both belong to the same turn. The span type behind this is the turn span, whose scope is one period of `running` and not necessarily the whole turn.